Not every Claude request on Google Cloud's Agent Platform ends up as an encrypted copy in the customer's Cloud Storage buckets. A prompt and its response are copied only when they go through an endpoint and model that the Anthropic account team's setup guide lists, and batch prediction never qualifies. Traffic with protected health information (PHI) has to be kept away from the feature altogether. The beta feature that stores these copies in buckets within the customer's Google Cloud project is Enterprise Frontier Safeguards (EFS).